**The non-lawyer gate in `/invention-intake`**

The ip-legal plugin in Anthropic's claude-for-legal GitHub repository includes a skill called `/invention-intake`. It gives an invention disclosure a first-pass screen across six areas (novelty signals, obviousness flags, § 101 eligibility, public disclosure and bar dates, detectability, and strategic value) and produces an invention screen memo. The memo's bottom line is one of three verdicts. PURSUE means enough screens are clear, or clearly fixable, to warrant a prior-art search and attorney review. INVESTIGATE means an open item needs more information or specialist review. DECLINE means a screen hit a fatal flag, with a concrete reason stated.

The skill's instructions add a step called the non-lawyer gate. When the user's role is non-lawyer, the skill directs Claude to end the memo with a fixed notice. The condition covers non-lawyers with attorney access and non-lawyers without it.

The notice opens by defining what the reader is holding: "This is a screening tool for your disclosure, not a patentability opinion." It then assigns the decision. Whether to file, and how to file, belongs to a registered patent attorney or agent.

Next, the notice addresses the two verdicts that keep an invention under consideration. A reader whose screen says PURSUE or INVESTIGATE is told that the next step "is not to file or draft claims." The step is to share the memo, together with the underlying disclosure, with patent counsel.

This wording matches the skill's broader guardrails, which forbid the word "patentable" as a conclusion and describe the screen as a triage step that feeds the attorney or agent responsible for patent prosecution without replacing that person.